**Manual mode in Claude Cowork**

Manual mode, labeled "Manually approve," makes Claude pause and ask for approval during a Claude Cowork task, and the user answers each request with Allow or Deny. The outcome for a connector tool depends on the permission set for that tool:

- "Always allow": approved
- "Needs approval": asks for permission
- "Always ask": asks for permission
- "Blocked": denied

Manual is the mode for approving every "Needs approval" action personally.